A bearer token lets a client call Claude in Amazon Bedrock, on the `bedrock-mantle` endpoint, without signing its requests with AWS credentials. AWS's own name for it is Amazon Bedrock API key. It ranks as the least preferred of the three authentication paths, since AWS advises signing with temporary AWS credentials whenever that is possible. Its intended use is software that can't sign requests.